**A message graph with a one-way arrow**

A manual-translation tool draws arrows between its agents from sent and received message events. For the model that gives the main agent guidance, an arrow comes in but none goes out, and the developer suspects dropped events.

Nothing was lost. In Claude Managed Agents (beta), the platform composes the input of an advisor consultation, so the agent never sends it. The session's event stream therefore has no `agent.thread_message_sent` event for the consultation. It shows the advice reaching the primary thread as `agent.thread_message_received`.

An `agent.thread_message_sent` event does exist in one place. Listing the events of the advisor's own thread, named `anthropic.advisor`, shows it there, and it holds the advice. The graph can draw the outgoing arrow from the thread's `session.thread_created` event. With an advisor model that redacts results, clients see only a placeholder. Advisor models are unavailable on Amazon Bedrock.